# Comparing the Slash Commands in Claude's Data Plugin

The Data plugin, a data analysis plugin in the Claude plugin marketplace, provides six slash commands. A slash command is a named instruction that begins with a forward slash. Each of the six has its own job.

| Command | Job |
|---|---|
| `/analyze` | Handles ad-hoc data questions |
| `/explore-data` | Profiles a dataset's shape and quality |
| `/write-query` | Produces optimized SQL with best practices |
| `/create-viz` | Makes Python visualizations |
| `/build-dashboard` | Builds interactive HTML dashboards with filters and charts |
| `/validate` | Runs quality assurance (QA) on an analysis before sharing |

Some of these commands sit close together, and the differences are worth spelling out.

**`/analyze` and `/explore-data`.** The first starts from a question, specifically an ad-hoc one that comes up as needed. The second starts from the dataset itself and profiles it, describing what shape the data has and how good its quality is.

**`/analyze` and `/write-query`.** A user who wants a data question handled turns to `/analyze`. A user who wants the SQL as the product turns to `/write-query`, whose output is an optimized query written to follow best practices.

**`/create-viz` and `/build-dashboard`.** Both present data visually, but in different technologies. Visualizations from `/create-viz` are made in Python. Dashboards from `/build-dashboard` are HTML, are interactive, and include filters as well as charts.

**`/validate` and the rest.** The other five commands explore data or produce queries, analyses and visuals, while `/validate` checks an analysis that already exists.